A team that prefers not to depend on a beta interface for certificates has an option when it deploys an MCP tunnel in Claude Enterprise, the link from claude.ai to a private Model Context Protocol (MCP) server. The stack's setup component normally uses the tunnel certificate API, which is in beta. Bringing your own certificates removes that use. Both the server certificate and the certificate authority (CA) must then satisfy the tunnel's certificate requirements.